Setting `timeout` replaces the 10-minute default in the Anthropic TypeScript SDK. In the constructor it governs every request from that client, and in the second argument of `client.messages.create()` it overrides the value for that call alone.

```typescript
const client = new Anthropic({ timeout: 60 * 1000 });

await client.messages.create(
  {
    max_tokens: 1024,
    messages: [{ role: "user", content: "Name three rivers." }],
    model: "claude-opus-5-6"
  },
  { timeout: 120 * 1000 }
);
```

Here the client allows one minute per attempt and this call allows two. Be aware that supplying `timeout` also switches off the SDK's check that refuses long non-streaming requests before sending them.